Replacement of a revoked CA on a Claude Enterprise MCP tunnel uses the normal certificate authority (CA) procedure for what you supplied at deployment, with three changes:

- If a connect token leaked, deploy the new token first.
- Skip revoking the old CA.
- If the procedure uses a setup token, still have an Owner revoke it and, on Helm, delete the `tunnel-setup` Secret.